**Writing a client-side check for event types before I create Claude Managed Agents sessions. What belongs on the allowlist for the startup events?**

Two entries: `user.message` and `user.define_outcome`. Those are the only types that `initial_events`, the array that seeds a session at creation in Claude Managed Agents (beta), will take.

```python
ALLOWED_INITIAL_TYPES = {"user.message", "user.define_outcome"}
```

Everything else is refused. `user.tool_confirmation`, `user.tool_result` and `user.custom_tool_result` respond to an agent turn, and no turn exists yet at creation. `user.interrupt` is out because there is no turn to stop. `system.message` is refused too, although a scheduled deployment's `initial_events` do take it. The Python set above is worth checking first, since a single event that fails validation rejects the whole create request and no session is created.